**Q: I assumed the example output in the embeddings tool search cookbook shows Claude calling `tool_search` before every tool. Isn't that what the runs demonstrate?**

No. The Claude Cookbook recipe "Tool search with embeddings" (November 24, 2025) records two runs of its Python notebook, which sets the model to `claude-sonnet-5-5`, and neither contains a `tool_search` call. For the Tokyo weather question, Claude called `get_weather` directly in turn 1. For the question about $10,000 at 5% for 10 years with monthly compounding, it called `calculate_compound_interest` directly in turn 1. Both final answers came in turn 2, built on mock tool results.

The request in that loop passes the tool library together with the search tool:

```python
tools=TOOL_LIBRARY + [TOOL_SEARCH_DEFINITION],
```

The search-then-use sequence appears in the recipe's description of the intended flow, and not in its printed output.